**Q: Did the November 2026 domain rule wipe old sign-out records from the Compliance API Activity Feed? And can we get coverage back for the people it excluded?**

Nothing was wiped. The November 13, 2026 change limited recording of account activities (for example sign-outs, account deletions, and sign-ins by email link or social login) to members whose email is on a domain verified by the parent organization. Activities recorded before the change stayed in the feed.

To record these activities for members on other domains, the fix was to verify those domains. Look into the consequences first, because verifying a domain can affect SSO. SSO sign-ins themselves were recorded as before.